**Worked example: paging through a project's attachments with cURL**

A Claude project groups related chats with custom instructions, knowledge base content, and attached files or text documents. For Claude Enterprise organizations, the Compliance API exposes projects through List projects, Get project details, List project attachments, and Get project document content. These endpoints also return projects in the new projects experience, where Claude runs the work in remote sessions.

The first request uses a Compliance Access Key with the `read:compliance_user_data` scope:

```bash
curl --fail-with-body -sS -G \
  "https://api.anthropic.com/v1/compliance/apps/projects/claude_proj_01KGp4eZNug9ri4kE35RSppq/attachments" \
  -H "x-api-key: $ANTHROPIC_COMPLIANCE_ACCESS_KEY" \
  -H "anthropic-version: 2026-10-21"
```

Suppose the response has an empty `data` array and `has_more` is `true`. The listing is not finished. A page can contain fewer entries than `limit`, or none at all, while more remain. Copy the response's `next_page` value into a shell variable named `NEXT_PAGE` and send it as `page`:

```bash
curl --fail-with-body -sS -G \
  "https://api.anthropic.com/v1/compliance/apps/projects/claude_proj_01KGp4eZNug9ri4kE35RSppq/attachments" \
  --data-urlencode "page=$NEXT_PAGE" \
  -H "x-api-key: $ANTHROPIC_COMPLIANCE_ACCESS_KEY" \
  -H "anthropic-version: 2026-10-21"
```

Repeat until `has_more` is `false`. The token is opaque, so pass it back unchanged. List projects uses the same scheme, while chats and the Activity Feed use `first_id`/`last_id` cursors.

Attachments arrive in ascending `created_at` order, and `id` decides ties. A file created at `2026-04-10T08:09:10Z` therefore precedes a document created at `2026-04-10T08:09:11Z`. If the project belongs to the new projects experience, the order is by file path instead. The project list itself is sorted by creation date, oldest first.